After updating Claude Code in April 2026, a team lead on a Team plan saw that new sessions were at high effort, although nobody in her group had changed anything. She wondered whether a shared configuration had been edited.

The cause was a changed default. Claude Code 2.1.94 (April 7, 2026) changed the default effort level from medium to high for several groups: API-key users, users on Bedrock, Vertex or Foundry, Team users, and Enterprise users. Her Team plan is on that list, so the update explains what she saw. The release named only those groups for the change. The level remains adjustable with the `/effort` command. Anyone on her team who preferred the earlier default can run `/effort` in Claude Code and choose medium.